Bug fixes, feature requests and performance optimizations are routine items on an engineering backlog that can be handed to automations. A one-time setup of those automations takes such work off the backlog, says Niteshift, a cloud agent platform powered by Claude, which lists the capability as "Automate Routine Work" in its Claude Marketplace entry.